A museum audio-guide chatbot on Claude Sonnet 5.5 gets one new field in a test build, and the response is a 400 whose message ends like this:

```text
block_binding: Extra inputs are not permitted
```

The developer concludes that the API caught the app tampering with its history and begins searching the message store. That reading is wrong. The preserved-thinking check, which verifies that a replayed `thinking` block still follows the same system prompt, tools and messages, is not shown to have run by this error. Today the Claude API returns it when `thinking.block_binding` arrives without its beta header.

Send the header along with the field:

```http
POST /v1/messages
anthropic-beta: thinking-binding-controls-2026-08-01
```

```json
"thinking": {"type": "adaptive", "block_binding": {"prefix_mismatch_behavior": "drop_block"}}
```